**Q: I'm new to this. My MCP server just takes a fixed bearer token, no OAuth. What JSON do I send to store it in a vault?**

Use a static bearer credential. With the Claude API's Managed Agents beta, POST to `/v1/vaults/{vault_id}/credentials` and put the token, the MCP server's URL and `"type": "static_bearer"` inside an `auth` object:

```json
{
  "auth": {
    "token": "bearer_exampletoken",
    "mcp_server_url": "https://example-server.modelcontextprotocol.io/sse",
    "type": "static_bearer"
  },
  "display_name": "Example credential",
  "metadata": {
    "environment": "production"
  }
}
```

`display_name` and `metadata` sit at the top level beside `auth`: the first is a human-readable name, and the second is arbitrary key-value data attached to the credential. Send the `anthropic-beta: managed-agents-2026-04-01` header with the request. The token won't appear in the response.